Before changing his team's approval policy, an administrator named Kwame wants to know which everyday actions can spend usage credits on automated pull request questions. In Claude Approvals, in public beta for Team and Enterprise plans, those questions are classifiers, and each run that calls a model is billed.

A classifier run can start when a pull request opens ready for review, is marked ready, is reopened, or is retargeted. One can also start when a push changes the diff or when someone reruns the Claude Approvals check.

Kwame's own edit counts too. After he merges a policy file change, such as one that ends observe mode (`mode: observe`), Approvals automatically evaluates some open pull requests, and that can start a run on each of them.